**`mcp.notification()` in a Claude Code channel server**

`mcp.notification()` is the call that a Claude Code channel server uses to push an event into a session. Here `mcp` is the server's `Server` instance from the `@modelcontextprotocol/sdk` package, and a channel is an MCP server that forwards outside events to Claude (research preview). The argument holds a `method`, set to `notifications/claude/channel`, and `params`, holding the event body in `content` and optional attributes in `meta`. This TypeScript call reports a CI failure with two meta keys:

```ts
await mcp.notification({
  method: 'notifications/claude/channel',
  params: {
    content: 'build failed on main: https://ci.example.com/run/1234',
    meta: { severity: 'high', run_id: '1234' },
  },
})
```